**I always assumed a thinking signature from the Claude API was useless on Google Cloud or Microsoft Foundry. True?**

That assumption is mistaken. The `signature` on a thinking block, which holds Claude's full thinking in encrypted form, works across platforms, so moving a conversation from one platform to another doesn't in itself invalidate it.

The limit to watch concerns accounts. Thinking blocks from some models work only in the account that produced them or in an account linked to it. This restriction is described under preserved thinking. Before you carry saved conversations into a different account, check whether the model that wrote the blocks is one of those, and whether the two accounts are linked.